**Reporting an unexplained Claude connector failure**

If you have run the diagnostic checklist for your MCP (Model Context Protocol) connector and Claude still can't connect or sign in, gather three things for Anthropic. Copy the reference ID beginning with `ofid_` from the claude.ai error, note the server URL, and pull what your server-side logs recorded during the attempt. Put them in a GitHub issue at https://github.com/anthropics/claude-ai-mcp/issues, the tracker for the `anthropics/claude-ai-mcp` repository.